**Last week I left some old thinking out of a conversation. Can I add it back now that I want the reasoning again?**

No. On Claude models with preserved thinking (Claude Sonnet 5.6 and Claude Haiku 5.5 among them), a thinking block that has been left out has to stay out on later Claude API requests.

Two related rules apply when you choose what to omit. First, thinking blocks that sit next to each other in one turn, with no other block between them, are checked together, so leave out the whole group or none of it. Second, if a turn's tool call is still open, send that turn's thinking back, so that Claude finishes the round with its reasoning.